Three addresses hosted Anthropic's developer documentation over the course of 2025. The first was docs.anthropic.com, under the name Anthropic Docs. The second, from September 16, 2025, was docs.claude.com, which came with the name Claude Docs. The third arrived on November 19, 2025 to unify the developer experience by putting documentation next to the Claude Console, and the second address was set to redirect to it. That third address is platform.claude.com/docs.